**Reading an empty list of Modal workspaces**

Ingrid manages cloud spending for a climate modeling group. She sees a log entry in which the list of Modal workspaces for the standalone Claude Science desktop app went from one name to nothing, and she assumes members are now locked out.

The entry means the opposite. It comes from the Compliance API feed (`GET /v1/compliance/activities`), where a `ClaudeOrganizationSettingsUpdated` activity reports changes to the Modal cloud compute workspace allowlist under the update type `claude_science_modal_workspace_allowlist_changed`. Its values are arrays of the Modal workspace names that members can connect to, and null or an empty list means any workspace is allowed.

```json
{
  "type": "claude_science_modal_workspace_allowlist_changed",
  "previous_value": ["climate-lab"],
  "current_value": []
}
```

Before this change members could connect only to `climate-lab`. After it, the allowlist no longer limits them to particular workspaces.